Aerial photographers book flights through a scheduling app, and its developer wants Claude to check conditions before suggesting a slot. So far the lookup function lives in one module, its description in another and its argument shape in a third, and the three keep drifting apart.

`betaZodTool`, a beta helper in the Anthropic TypeScript SDK, holds them in one definition with four fields. `name` identifies the tool, `inputSchema` is a Zod schema for its input, `description` says what the tool does, and `run` is the function that receives the input and returns the result.

```typescript
import { betaZodTool } from "@anthropic-ai/sdk/helpers/beta/zod";
import { z } from "zod";

const weatherTool = betaZodTool({
  name: "get_weather",
  inputSchema: z.object({ location: z.string() }),
  description: "Get the current weather in a given location",
  run: (input) => `The weather in ${input.location} is foggy and 60°F`
});
```

Passing `weatherTool` in the `tools` array of `client.beta.messages.toolRunner()` makes it available to the model.